**Does anything need Anthropic's sign-off before I attach my own key to a workspace on Claude Platform on AWS, or is it all self-serve in AWS?**

One item does need Anthropic's approval. Before you attach a customer-managed encryption key (CMEK) on Claude Platform on AWS, Anthropic must have approved your organization for Access Transparency. A second condition goes with it: the Compliance API must be on.

If either one is missing, Anthropic can refuse to attach the key. Creating the AWS KMS key and writing its key policy are things you do in your own AWS account, but they don't stand in for these two conditions. Verify that the Compliance API is on and that the Access Transparency approval is in place before you get to the attach step.